Truncation in Compliance API session transcripts from Anthropic applies to tool data, and it works the same for local sessions (on users' machines) and remote sessions (in the cloud). Each `tool_use` input, which is what Claude passed to a tool, is cut to 10,000 bytes by default. Each `text` entry in a `tool_result`, which is what the tool returned, has the same default. On request, the limit rises to about 1 MiB for each input or entry.